A smart-thermostat assistant gives Claude a tool for changing temperature settings, and the team has just set `strict: true` on it. Their architecture notes already describe data handling for JSON-shaped replies, and someone asks whether the tool needs a separate entry.

One entry covers both. Setting `strict: true` on a tool is called strict tool use, and it runs through the same grammar pipeline as structured outputs, the Claude feature for responses that follow a JSON schema. The zero data retention (ZDR) terms are shared too, with eligibility that is qualified.

In practice, the JSON schema is the only thing cached, and it stays for up to 24 hours since last use. Prompts and Claude's outputs are not stored. Restrictions apply to Covered Models, for strict tool use just as for structured outputs, so the team should copy that caveat into the notes.